**Unsure which workspace the operator belongs to?**

A Linked billing app (beta on Claude Platform) accepts as its default workspace only one that is unarchived and counts the operator service account among its members. If you don't know where that account is a member, there is a pick that always works, since all service accounts belong to it: the built-in workspace named **Default**. Save the operator service account first, or the setting won't be shown. After that, go to the **Client authentication** tab, click **Choose workspace** beneath the account, make your selection, and finish with **Save**.